After a refactor, a homebrewing recipe assistant stopped logging any complaints about changed prompts. The developer took the silence as good news, yet cached reads had not improved.

Silence proves less than it seems. With cache diagnostics on the Claude API, a response's `diagnostics` field is `null` in three situations: nothing diverged before the last cache breakpoint, the request sent `previous_message_id: null` (a first turn), or the request omitted the `diagnostics` object altogether. Only the first situation says the two requests matched.

The developer should therefore inspect the outgoing request. If the refactor dropped the `diagnostics` argument, or the variable holding the previous response `id` is being reset each turn, no comparison ever ran. Once a real `id` is going out, a `null` result with low or zero `usage.cache_read_input_tokens` means the requests match but the entry expired or the prompt is below the minimum cacheable length.